Two CTOs compare notes over lunch. Marcus's logistics firm uses Claude only for its own staff, who summarize shipping reports with it. Adaeze's company sells a customer support chatbot, built on Claude, to online shops. Both wonder whether they must label requests by customer.

The feature in question is user profiles, opaque identifiers assigned to each end customer and sent with every request made for them. They are designed for platforms that offer Claude in a product or service to people outside their company, which describes Adaeze's business. They are also required in some cases, including when Anthropic has told a platform to use them, so such an instruction would make them mandatory for her. Marcus can skip them: when only your own company uses Claude, user profiles aren't needed.